**Comparing the Four Quadrants of a Strip Profile**

A strip profile is a company profile for pitch books and similar materials. The fsi-strip-profile skill in the investment-banking plugin of anthropics/financial-services gives each quadrant of the slide its own target and subject matter.

| Quadrant | Target | Content listed |
|---|---|---|
| Company Overview | 6-8 bullets minimum | HQ, founded, employees, CEO/CFO, market cap, ticker, industry, key stat |
| Business & Positioning | 6-8 bullets | Revenue drivers, products, market share %, competitive moat, customer count, geographic mix |
| Key Financials | Table with 8-10 rows, or a chart plus 4-5 key metrics | Revenue, EBITDA, margins, EPS, FCF, growth rates, valuation multiples |
| Fourth quadrant | 5-7 bullets | Ownership %, recent M&A, developments, catalysts |

Key Financials is the only quadrant whose target is a table or chart instead of a bullet count.

Several of these items match the metrics that the skill requires during research. Revenue, EBITDA, margins, EPS and FCF (free cash flow) are collected for ±3 years, along with year-over-year growth rates. Valuation consists of market cap, EV (enterprise value), EV/Revenue, EV/EBITDA and P/E. Ownership means the top 5 shareholders and the percentage each holds. Segment data is a percentage breakdown by product, by geography, or both.

Market figures and forecasts have different listed providers. For price, shares, market cap, net debt, EV and ownership, the skill names Bloomberg, FactSet and CapIQ. For estimates of NTM (next twelve months) revenue, EBITDA and EPS, it names FactSet/CapIQ consensus.